**Turning a group's role IDs into names and permissions**

*I'm building a page that shows what each Claude Enterprise group grants. Groups only give me `role_ids`. How do I get something readable?*

`role_ids` lists the IDs of the custom roles attached to the group, and the Admin API's custom role endpoints resolve them. Call `GET /v1/organizations/rbac_roles/{rbac_role_id}` for the role and `GET /v1/organizations/rbac_roles/{rbac_role_id}/permissions` for what it grants. Plan for some lookups to return 404. Groups are shared across your parent organization, but each organization under it keeps its own role catalog. When an ID refers to a role in a different organization under the parent, your key gets a 404 for it, so don't treat that response as proof that the role is gone.